Visit reminders, incentives for attending visits, and having more than one method of contacting each participant are ways to keep people enrolled in a clinical trial. When a study requires long-term participation, describing retention procedures of this kind is a suggested part of the protocol or its manual of procedures (MOP). The suggestion is found under "Strategies for Recruitment and Retention," Section 5.5 of the NIH/FDA clinical trial protocol template bundled in Anthropic's Clinical Trial Protocol skill.